**New here. I built a small web page that loads Anthropic's SDK directly, with no server. Is there a setting I have to flip for that?**

There is one. Anthropic added support for using the SDK in browsers on August 22, 2024, and the feature was enabled by an option in the SDK instantiation, meaning the place in your code where you create the SDK client:

```
dangerouslyAllowBrowser: true
```

Copy the name exactly, including the capital A and B, and give it the value `true`. It belongs at instantiation, so don't put it in an individual message request or send it as a header. On the API side, the August 2024 change returned CORS headers in responses.